Making analytics available to everyone, business users included, is the benefit that one Claude marketplace listing attaches to natural-language querying. A user phrases a request in ordinary language and uses it to execute SQL queries. The product that works this way is the Snowflake MCP server, shown on claude.com under the title "Snowflake" as something that can be added to Claude.